**Running Claude Code when something happens in a repository**

To have Claude Code start work in the cloud whenever a pull request, a release, or an issue changes, attach a GitHub trigger to a cloud scheduled task. Those are the three kinds of event the trigger supports, listed as Pull request, Release, and Issue. The choice can be narrow, for example only `pull_request.opened`, or it can cover all actions within one of the three. Scheduled tasks used to be named routines and remain a research preview, and the repository needs the Claude GitHub App before its events can start a run.